**Questions about getting started with `merchant_agent_sdk`**

`merchant_agent_sdk` is the package in Anthropic's anthropics/commerce-agents repository that runs the merchant agent, a back-office assistant for a business's staff, on the Claude Agent SDK.

*How is it installed?*
`scripts/install.sh` installs the package together with its dependencies. The CLI that the SDK starts comes bundled in `claude-agent-sdk`.

*Is an API key mandatory?*
No. `ANTHROPIC_API_KEY` works, and so does an already authenticated Claude Code installation.

*What is the quickest way to see a result?*
Send one message with `--once`, or omit the flag to chat with the mock store:

```bash
python merchant-agent/runtime-agent-sdk/main.py --once "how did last week go"
```

The console prints four things: the reply, every presentation payload as JSON, the tools that were called, and the cost.

*Will a `CLAUDE.md` file in a parent folder affect the agent?*
It will not. `make_options`, the function that builds the SDK options, stops the CLI from loading any `CLAUDE.md` above the working directory.

*Does the CLI rewrite what the user types?*
User text goes to the model unchanged, because `make_options` sets `verbatim_prompts` and switches file mentions off.

*What else can be configured through `make_options`?*
Along with `backend`, it takes `config`, `session_id`, `merchant_id`, `operator`, `max_turns` and `skills_dir`. A project with its own skills points `skills_dir` at that directory, replacing `../skills`. The `operator` value is what the backend stamps on changes staged in the conversation.